**The one input that must be supplied**

An Anthropic API key enabled for two kinds of use, the Claude API and Claude Code, is what the claude-code-security-review GitHub Action needs in order to perform its security analysis. Every other input of the action is optional, but this one is required and comes with no default. Its name is `claude-api-key`, and the README's example workflow sets it like this:

```yaml
claude-api-key: ${{ secrets.CLAUDE_API_KEY }}
```